# Briefing for administrators: managed settings and accounts in Claude Code 2.1.337

Four changes in version 2.1.337 of Claude Code, Anthropic's agentic coding tool, affect people who manage it for an organization.

**Sign-in keeps local policy.** When a user signs in to an organization managed in Anthropic's Enterprise Admin Console, the computer's managed allow rules and default mode are now kept. The computer's status line and MCP server list are kept as well, but only when the console has none of its own.

**The MCP allow list no longer stops Artifacts.** Claude Code has its own Artifacts server, and `allowedMcpServers` stopped blocking it in this release. An administrator who relied on the allow list to keep that server out has two controls that still work: `deniedMcpServers` and the organization's Artifacts setting.

**Self-hosted runners report three host conditions.** A runner now tells Anthropic's service when its host does any of the following:

- asks for another model provider
- defaults to plan mode or accept edits mode
- bans auto mode in managed settings

**Mixed credentials are refused in one case.** The ← key and the `/background` command now refuse a session when two things are both true: the session uses `CLAUDE_CODE_OAUTH_TOKEN` from the user's shell, and the user's saved login belongs to another organization. A user who reports this refusal after updating should compare the organization behind the shell token with the one behind the saved login.